For a broadcaster's internal catalog, a front-end developer is sketching one card per Claude add-on and needs to know what data can fill it. The Plugins API, available only to Claude Enterprise organizations without HIPAA readiness enabled, supplies it through `GET /v1/organizations/plugins`, called with an Enterprise Admin API key that has `read:plugins`.

The response wraps plugin objects in a `data` array beside a `next_page` token. Every object has `"type": "plugin"` and an `id` starting with `plugin_`. The remaining fields are:

```text
name, display_name, description, reach
served_version_id, served_version_pinned, latest_version_id, manifest_version
owner, marketplace_id, created_by
organization_installation_preference
organization_installation_preference_inherited
content_scan: status, assessment, reason
components[]: type, name, description
created_at, updated_at
```

The card can take its title from `display_name` and build its contents list from `components`, where `type` has values such as `skill` or `mcp_server`. A component's `description` can be `null`, so the layout should allow for a blank.